**Troubleshooting a Claude Code launch day**

These entries cover problems that an admin can meet when announcing Claude Code, Anthropic's AI coding agent, to an engineering organization, with the preventive steps recommended by the Claude Code communications kit in the Claude Help Center.

**Many people report that they cannot sign in or install.**
Proxy or firewall issues in the company's environment can surface here. The preventive step is to test Claude Desktop sign-in on at least one machine in that environment before the announcement goes out. When the message offers the terminal route, the install command needs the same test. The terminal steps given to users are:

```
curl -fsSL https://claude.ai/install.sh | bash
cd <your-repo>
claude
```

The first line installs Claude Code, the second moves into the repository, and the third starts it.

**Questions arrive in scattered places.**
Create a `#claude-code` channel ahead of time and link it in the announcement, which gives questions a single destination.

**Questions reach the channel but sit unanswered.**
Assign a named owner to the channel for the first 48 hours. Launch-day questions left without a reply kill momentum.

**Replies ask "where does my code go?" and no one has an answer at hand.**
That question is expected to be the first reply. Prepare a link to the Data Usage page, or an internal equivalent, before sending.